**Fixing `path not read` as a plugin maintainer**

The Claude Code error `path not read` means an MCP or LSP server file named by a plugin was skipped because of its path. If you maintain the plugin, store the server file inside the plugin directory. Then reference it in the plugin manifest or the marketplace entry with a path that begins with `./` and contains no `..`:

```text
./servers/x.json
```

Claude Code rejects a `..` part even when the path ends up inside the plugin, so `./sub/../x.json` fails too.